**How do I get Claude Approvals to insist that someone other than the author signs off on every file in the repo?**

Add this rule to a root policy file that you enforce:

```yaml
# .claude/approvals.yml
version: 1
rules:
  - purpose: "A change takes one person who isn't an author."
    paths: ["**"]
    nested: inherit
    verdict:
      claude: comments
      seats: [{ count: 1, from: [humans, "!pr/authors"] }]
    advisory: [claude/code_review]
```

The **Claude Approvals** check then requires approval on every path from one person other than the authors. It blocks merges only where the check is required in GitHub. For paths that need more people, copy the rule, narrow `paths`, and raise `count`.

If you have an organization policy, a repository rule can replace its rules, even stricter ones, so first set `nested: inherit` on any organization rule that you want to keep. A machine user can still fill a `humans` seat unless you exclude its login.